**Q: I'm on an Enterprise plan. When I save a default model in Claude Code, is it stored only in my local settings?**

It may be stored in a second place. On an Enterprise plan, if you're logged in with your claude.ai account and save a default with `/model`, Claude Code writes the `model` field in your user settings and also records the choice on that account. The account recording requires Claude Code v2.1.280 or later.

Two picks are exceptions: choosing Default or `opusplan` (the alias that uses `opus` in plan mode and `sonnet` for execution) leaves the recorded choice unchanged. Whatever was recorded before stays on the account after either selection.